**Where does the Zoom plugin for Claude point me for Contact Center on Android?**

The Zoom plugin lives in the `partner-built` folder of the GitHub repository anthropics/knowledge-work-plugins. It is a Claude plugin for planning, building and debugging Zoom integrations. Its contact-center skill includes an Android reference map of the Zoom Contact Center Android SDK, at `partner-built/zoom-plugin/skills/contact-center/android/references/android-reference-map.md`.

The map names this page as its primary reference: https://marketplacefront.zoom.us/sdk/contact/android/index.html

Below that link, the map lists the SDK's core types, listener types, enums and common methods, and it ends with two deprecation notes.